A `role: "system"` message appended in the middle of a Claude API conversation is safe for preserved thinking under two conditions: it stays at its position, and later requests replay it verbatim. Cleared turn-scoped messages get the same treatment. The prefix check, which confirms that the conversation before a replayed thinking block is unchanged, then finds no edit. The allowance ends if the client moves, rewords or deletes such a message after it has been sent.